One row in a platform engineer's nightly export has no clear answer about whether a role can use a Claude connector. The row reads `"permission": "unknown"`, and he wants the job to resolve it. The export calls List Connector RBAC Roles (`GET /v1/organizations/connectors/{connector_id}/rbac_roles`), where `unknown` means the role's access was not determined, not that it is `blocked`. The remedy has two steps. The job first reads the same page again. If the role is still `unknown`, the job lists that role's permissions through the List RBAC Role Permissions endpoint, which needs one of its own scopes, such as `read:org_audit`. The connector listing is in the beta Connectors API, requires `anthropic-beta: ce-connectors-2026-09-16`, and works only for Claude Enterprise organizations, not Claude Console organizations or those with HIPAA readiness enabled.